A solo consultant wants to know roughly what share of his Claude conversations went to proposals, research, and travel planning. He has started a spreadsheet and is sorting chats into categories by hand.

Claude's monthly recap has a section called "What you used Claude for" that gives a proportional breakdown of the themes and topics brought to Claude over the period, each with a short description and a percentage. Above it, the recap opens with a short headline and paragraph that name the actual work and themes from his conversations rather than offering generic praise. Recaps are designed not to itemize sensitive or distress-related topics with counts or percentages.

He can open it on the web at Settings > Wellbeing by selecting "View" under Reflect. It requires memory on and a Free, Pro, Max, or Ultra plan, not Team or Enterprise.